**Budgeting for an upgrade from a model that doesn't think by default**

A team estimating spend for a Claude API migration may assume that identical requests produce similar output charges. That assumption fails when the old model kept reasoning off unless the request set `thinking` and the new one is Claude 5 or later. The newer models think by default, and those reasoning tokens are billed as output. The estimate should therefore include thinking, even when the code never mentions the `thinking` parameter.